Two questions can be asked about an email address from inside a Claude conversation: whether it is verified, and whether it is able to receive mail. Checking both is one of the uses listed for RocketReach, a connector in the Claude marketplace that also finds work emails, phone numbers and company data.